**Where do the pixel numbers start?**

Lucia tests an online floor-plan editor for a furniture retailer. Her automated clicks are logged as pairs of numbers, and she wants to mark them on screenshots for a bug report. First she has to know which corner the numbers count from.

In the Claude Messages API, a point to act on in the browser is a `BrowserCoordinateTarget`:

```json
{ "type": "coordinate", "x": 640, "y": 220 }
```

The `type` is `"coordinate"`. The number `x` counts pixels from the left edge of the viewport, and `y` counts pixels from its top edge. Both have a minimum of 0, so negative values are out of range. The point is expressed in viewport pixels, which is the same frame as a full-viewport screenshot. On such a screenshot, Lucia marks the example above 640 pixels from the left and 220 pixels from the top.